How large can a tool response be before it is refused, and how much of a result can be stored? Both questions come up when connecting Model Context Protocol (MCP) servers, which give agents tools, to self-hosted Claude Managed Agents. Anything above the cutoff is turned away with an error for the model, and storage tops out at that same size, though the model might read only part of a long result. One number answers both: 8 MiB.